A member of a Claude Team plan who wants to get into another app with their Claude account does so on that app's site. The app then receives an ID, when and how the member last logged in to Claude, and their name and email address if it asks. This capability is the beta feature called signing in to other apps with Claude.